A backend engineer at a travel company is writing the part of an offboarding tool that records each person removed from a workspace. He needs to define a data type for the removal result and wants to know which fields to include.

The Claude API's Workspace Members resource defines a `MemberRemoveResponse` object with three fields:

- `type`, the deleted object type. For Workspace Members it is always `"workspace_member_deleted"`, which is also its default.
- `user_id`, a string holding the ID of the User.
- `workspace_id`, a string holding the ID of the Workspace.

Because `type` has one fixed value for Workspace Members, his code can compare it against `"workspace_member_deleted"`. The two string fields give him what his log entry needs: which user, and which workspace.